It is Aaliyah's first week as a systems administrator at a construction firm on Claude Enterprise. A project manager asks who the site-report Plugin is meant for, and she wants a quick answer from her terminal before building anything larger.

One call to the Plugins API's List Plugin Installation Settings endpoint lists the settings of an organization-owned Plugin. She stores the Plugin's ID, prefixed `plugin_`, in `PLUGIN_ID`, and an accepted key in `ANTHROPIC_API_KEY`, such as an Admin API key with the `read:plugins` scope:

```bash
curl https://api.anthropic.com/v1/organizations/plugins/$PLUGIN_ID/installation_settings \
    -H 'anthropic-version: 2026-10-21' \
    -H "Authorization: Bearer $ANTHROPIC_API_KEY"
```

The key travels as a Bearer token in the `Authorization` header, and the `anthropic-version` header is set to `2026-10-21`. A 200 response holds a `data` array of settings and a `next_page` token.